Six tools make up the set an AI agent gets for browsing and buying travel eSIM plans from one Claude marketplace plugin. They are `browse_plans`, `create_checkout`, `complete_order`, `purchase`, `get_payment_providers` and `get_payment_status`. All six come from the Saily MCP server, which serves the eSIM store Saily and its mobile data plans for 190+ countries.